Projects in claude.ai don't apply to Claude Tag, the product that puts Claude in Slack. Claude reads neither a Project's instructions nor its knowledge while working in Slack, and no Slack channel can be pointed at a Project. Standing guidance for a channel goes in Claude Tag's custom instructions instead, which can be set for all of Slack, for a workspace or for a single channel.